**Q: New skill author here. How do I label what kind of legal content my skill bundles, and what if it seems to fit two labels?**

Use the `freshness_category` field in `SKILL.md` frontmatter. The legal-builder-hub plugin in Anthropic's claude-for-legal repository accepts four values:

- `regulatory` covers rules, statutes and agency guidance, which move fast.
- `procedural` covers court rules, filing procedures and forms tied to procedure.
- `stylistic` covers house style, formatting templates and clause libraries.
- `stable` covers historical references, bar exam outlines and doctrinal primers that move on the scale of years, not months.

When you are unsure, pick the narrower, faster-moving category. A skill that seems to sit between `regulatory` and `stable`, for example, should be marked `regulatory`.